Kwame's company sends outbound traffic through its own corporate gateway, and his agent's calls fail in several ways once he chains to it. He runs srt-proxy, the standalone proxy of Anthropic's Sandbox Runtime, with `--parent-proxy`, which sends every allowed request through that parent in a CONNECT tunnel. Three `X-Deny-Reason` codes concern this setup. `parent_refused` (403) means the parent answered the CONNECT with 407 or with any 403 other than `403 unlisted`, which is reported as `host_not_allowed` instead. `parent_unavailable` (502) means the tunnel did not open for another reason or failed before a response. In that case the request may have been sent, which Kwame has to weigh before retrying it. `tunnel_required` (403) means the client sent a request without a CONNECT, whatever its method.